**Q: Last night a plugin's scan was `processing`; today it has a verdict, yet `updated_at` is identical. Bug?**

Expected behavior. In the Claude Enterprise Plugins API, `updated_at` normally signals new content or a new served version. A change to `content_scan` alone, such as a verdict arriving later, leaves it untouched.

Watch for a second gap too. A waiting version (one that is stored but has not yet become the served version) moves `updated_at` when it becomes served, but not necessarily when it is stored. To catch one early, save each plugin's `latest_version_id`, the ID of its newest version, and compare it with the value from your previous run. Read `content_scan` directly from the plugin list on every run.